File bodies, code blocks and documents make large tool arguments, and a client streaming from the Claude API sees none of such an argument until Claude has finished generating all of it. A call carrying only `{"location": "Paris"}` goes through the same process, yet nobody notices because the value is so small. The mechanism behind both cases is the API's default buffering of tool-input parameters, which applies to any user-defined tool that does not set `eager_input_streaming: true`.